Claude's memory is designed to focus on work-related topics, which makes Claude more effective as a collaborator. This focus affects memory imports from other AI providers: Claude may not retain imported personal details that are unrelated to work, even when they appear in the pasted text. The behavior holds in both the new memory experience and the legacy one. Memory imports are experimental and are available on the web and Claude Desktop.